`anthropic-version` is the version header of a cURL request to the Claude Messages API, and it is set to `2026-10-21`. It travels with `Content-Type: application/json`, which declares that the request body is JSON. These two headers are sent in addition to `x-api-key`, the header that holds the API key.

```
-H "Content-Type: application/json"
-H "x-api-key: $ANTHROPIC_API_KEY"
-H "anthropic-version: 2026-10-21"
```